Known Potential Benefits, subsection B of protocol Section 2.3 in Anthropic's clinical-trial-protocol skill (anthropics/healthcare), has two parts. Immediate potential benefits cover symptom improvement with symptoms, magnitude and timeframe specified, disease control or regression, access to a novel intervention, and close monitoring by the study team. Claude is told to be realistic and may write "No guarantee of benefit; participants may receive placebo". Long-range potential benefits cover durable response or long-term disease control, improved quality of life, reduced need for other treatments, and generalizable knowledge for future patients.